**Questions and answers on the two ways to set up TestDino**

*How can an AI agent be connected to TestDino?*
TestDino documents two routes. One adds its hosted remote MCP server, which gives agents access to TestDino test data, to the agent's MCP config. The other installs TestDino as a Claude Code plugin.

*What does the config route involve?*
The user adds this entry, reloads the client and starts a new chat:

```json
{
  "mcpServers": {
    "testdino": {
      "url": "https://mcp.testdino.com"
    }
  }
}
```

*What does the Claude Code plugin route involve?*
The user adds TestDino's marketplace and then installs the plugin from it:

```text
/plugin marketplace add testdino-hq/TestDino-Plugins
/plugin install testdino@testdino-plugins
```

*What does the plugin load?*
It loads the TestDino skills together with the remote MCP server. After the user opens a new chat and signs in at the prompt, the TestDino tools are available.

*Which step do the routes share?*
Both call for starting a new chat once the setup is done.

*Is Claude Code the only supported agent?*
No. TestDino Plugins supports MCP-compatible AI agents and names Claude Code, Cursor and Codex. Its other supported integrations are Playwright and GitHub Actions / CI/CD pipelines.

*Can the setup examine test code as well as results?*
Yes, for Playwright. The TestDino audit flow runs on Playwright test code, and a prompt such as `Run a TestDino audit on this Playwright spec` requests it.